The `anthropic-beta` header is how beta features pass through on Claude Platform on AWS, the offering that Anthropic operates and that AWS handles authentication and billing for. An integration migrated from Amazon Bedrock can use more Claude API beta features by sending this header. The migration also typically brings new models and features on the same day they reach the Claude API. Neither gain is unconditional: both are subject to the feature limitations documented for Claude Platform on AWS.